**Decision guide: trust, permission and sign-in choices in Claude Code 2.1.336**

Several changes in Claude Code 2.1.336 concern what the tool is allowed to do and how a person answers when it asks.

**You started with `--add-dir` and do not want that directory.** The startup trust prompt offers two ways out. Answer No if you still want to work: in most cases the session now starts without that directory, where it used to exit. Press Esc if you want to leave, because Esc still exits.

**An in-process agent teammate is waiting on a permission prompt.** You can now answer that prompt from Remote Control. The same version also added search to the command lists in `/help`, and clickable file names and labelled links in Claude Code Desktop's terminal on macOS and Linux.

**You rely on computer use on macOS.** Plan for tighter limits. The feature was updated to newer safety rules, under which more clicks are refused and some apps are view only.

**You run in auto mode.** Expect its safety review to cover more ground, since it was changed to review more Bash and PowerShell commands.

**You administer an organization in Anthropic's Enterprise Admin Console and must pick a managed setting.** Choose the new `allowedAdminConsoleOrgUUIDs` when the organization's settings should apply after sign-in while API keys and tokens remain allowed. Allowing them is what sets it apart from `forceLoginOrgUUID`.